The admin console of a regional theater company lists its Claude teams, and the developer wants a padlock icon beside the ones that staff shouldn't try to edit. In a Claude Enterprise organization these teams are groups, and the Admin API marks each one with a `source_type` that settles the question.

A value of `"direct"` means the enterprise created the group itself, through the API or in claude.ai organization settings at `https://claude.ai/admin-settings`. Such a group works with every group endpoint. A value of `"scim"` means the company's identity provider provisioned it, so it can be read but not modified. With the Python SDK and an Enterprise Admin API key holding `read:rbac_groups`, the padlock comes from one comparison:

```python
import anthropic

client = anthropic.Anthropic()

for group in client.beta.organization.rbac_groups.list(limit=20):
    locked = group.source_type == "scim"
    print(group.name, "locked" if locked else "editable")
```

Group endpoints aren't available to Claude Console organizations.